`details.plugin_id` in a `plugin_name_taken` error (409) from the Claude Enterprise Plugins API points to the plugin already holding the name in that marketplace:

```json
"details": {
  "error_code": "plugin_name_taken",
  "plugin_id": "plugin_01Hq3vX8kZcN2mB7pR4tY9wL"
}
```

Someone else might have made that plugin. Get it and read `created_by`, which is `null` when no creator is recorded. Upload versions to it only when it is the plugin you meant to update. In every other case, including a response without `plugin_id`, upload under another name.